How do you keep the SDK client for Claude Models on Google Cloud (Anthropic managed) from adding its own `Authorization` header when a proxy already attaches the Google access token? Turn authentication off in the client, and drop the credential options, since they can't be used together with this setting. The name is `skip_auth` in Python, with `SkipAuth` in Go, `.skipAuth()` in Java, `skipAuth` in PHP and TypeScript, `GoogleCloudClientOptions.SkipAuth` in C#, and `.auth(Auth::None)` in Rust.